**Q: Our release agent sits on a long deploy while the release note waits. Do I need a second session in Claude Managed Agents to get both done?**

One session is enough with async tools (beta, header `managed-agents-2026-04-01`), which let your client message the agent while a custom tool runs. Anthropic's tutorial client in Python starts the tool when its call event arrives, asks for the draft in the meantime, and sends a `user.custom_tool_result` event once the deploy finishes:

```python
case "agent.custom_tool_use" if event.name == "deploy":
    threading.Thread(target=deploy, args=(event.id, event.input)).start()
    send_message("While that runs, draft the release note.")
```

Here `deploy` runs your code and sends its result, and `send_message` posts a `user.message` event. The session needs async tools turned on, but the tool definition stays the same. This client skips permission outcomes, so use it only with tools on `always_allow`.